Hannah leads a small team that automates data entry for a furniture wholesaler. She wants to adjust the settings of one desktop action without touching the others, and she needs to know what to call that action in the configuration.

The Claude API beta Messages reference provides `BetaComputerToolsetConfigs`, the per-member configuration for `computer_toolset_20260801`. A member is one of the individual tools in the toolset, such as `scroll`, `wait` or `zoom`. The object has one optional field per member tool, keyed by the member name.

That key is the same name the member's `tool_use` blocks carry. Hannah already logs those blocks, so the answer is in her logs: a block with `name: "left_click_drag"` is configured under the key `left_click_drag`, and a block with `name: "hold_key"` under `hold_key`. No separate mapping between configuration names and call names is needed.